Priya administers developer tooling for an insurance firm and wanted to retire Opus 5 in Claude Code while letting everyone keep Opus 5.5. She blocked `"claude-opus-5"`, and the next morning developers reported that Opus 5.5 had vanished from the `/model` picker too.

This is how the `deniedModels` setting reads an ID that has no minor version. An entry of `"claude-opus-5"` blocks Opus 5 and also later minor versions such as Opus 5.5. To target Opus 5 alone, she spells out the zero:

```json
{
  "deniedModels": ["claude-opus-5-0"]
}
```

This entry blocks Opus 5 without blocking Opus 5.5. The setting belongs in her organization's managed settings, because Claude Code ignores it in user, project, and local files and in `--settings`. It requires Claude Code v2.1.283 or later.